**Asking Claude for help with a doc or sheet you were invited to**

If an email invitation (beta) gave you access to a Claude Docs doc or a Claude Sheets sheet, Claude can work on it alongside you. Look at the top of the doc or sheet for the control that opens a conversation. Sheets have one exception: the control is missing in Claude Mobile, and you need a browser to reach it. The button is labeled "Start chat" the first time, and it reads "Chat" once you've begun one.